`new_tab`, a member of the Claude API's browser use tool, takes an empty `input`, opens a tab, and makes it active. The successful result returns the full tab inventory in a `browser_state` block with exactly one `tab_opened` state change, whose `tab_id` matches the entry marked `active: true`. Report the URL the tab was opened at, not a later redirect target; later results give the then-current URL.

```json
{
  "type": "tool_result",
  "tool_use_id": "toolu_01WvHSbQVV9j5nWGvTmk4vNL",
  "toolset_name": "browser",
  "content": [
    {
      "type": "browser_state",
      "tabs": [
        { "tab_id": "tab-1", "title": "Documentation", "url": "https://example.com/docs" },
        { "tab_id": "tab-3", "title": "", "url": "about:blank", "active": true }
      ],
      "state_changes": [{ "type": "tab_opened", "tab_id": "tab-3" }]
    }
  ]
}
```